Members can have Cowork's features inside claude.ai chat through Chat and Cowork unified, and List User Activity (`GET /v1/organizations/analytics/users`, Claude Enterprise plan, `read:analytics` API key) reports what they do with it turned on in a dedicated object. Cowork activity goes under `sessions` and chat activity under `chat`, the two halves of `chat_cowork_unified_metrics`. Parsers should handle a missing key, since responses leave the object out entirely where Chat and Cowork unified is not available.